For difficult routes only, a hiking-guide app should make its trip-planning agent think harder, while everything else about the agent stays put. The developer considers saving a second copy of the agent for these cases.

Claude Managed Agents handles this without a copy, through a per-session `model` override supplied at session create. Both `effort` (the effort level) and `inference_geo` (the pin on which geography serves model requests) are applied when they appear inside it.

Since the override replaces the agent's whole `model` object, values to keep must be repeated. If the agent has `{"id": "claude-opus-5-6", "effort": "medium", "inference_geo": "us"}`, the override's `model` becomes:

```json
{"id": "claude-opus-5-6", "effort": "high", "inference_geo": "us"}
```

Dropping `inference_geo` would clear the pin for that session, and dropping `effort` would give the model's default level. A level the model doesn't support returns a 400.